**Q: New to Claude Science here. One of the databases I want to search needs an API key. Should I just paste it into the chat so Claude can use it?**

No, keep the key out of your messages. Claude Science, which is in beta and needs a paid Claude plan, lets you save a key for any site that appears in **Settings > Capabilities > Credentials**.

There are two places to add it. One is the **Credentials** page itself, and the other is the card that appears under Claude's reply. Saving works only for listed sites, so check that your database appears in **Credentials**. If the service offers a connector, use that instead, because a connector doesn't put a key where code can read it.